**How tolerant parsing treats malformed tool input in Python and TypeScript**

Tolerant partial-JSON parsing is how the Python and TypeScript Claude SDKs assemble the input of a tool that sets `eager_input_streaming: true` (unbuffered streaming from the Claude API). The parser salvages what it can. An unescaped quote inside a string closes that string early, and trailing garbage is discarded, so the caller often receives a quietly shortened object with no exception. Because silence proves nothing, the parsed input must be validated against the tool's schema every time, before the tool runs.